A freelance researcher who uses Claude.ai has read about giving Claude reusable instructions and a standing set of background documents. She has an analysis due next week and wants to know where to click first.

Anthropic's March 5, 2026 guide "Skills explained" lists three starting steps for Claude.ai users. First, enable Skills in Settings → Features; Skills are folders of instructions, scripts and resources that Claude loads when relevant to a task. Second, create a first project at claude.ai/projects, where background knowledge for an initiative lives. Third, try combining project knowledge with Skills for the next analysis task.

The combination works because the two features cover different needs: the guide describes Projects as always-loaded reference material and Skills as procedural knowledge that loads on demand. Her background documents would go in the project, and a Skill would supply the method.